**Giving Claude room to think**

Anders builds a scheduling tool for a bus depot. Some questions are trivial and others involve tangled shift rules, and he has been appending "reason step by step" to the hard ones.

The Claude API's `thinking` parameter configures Claude's thinking directly. With adaptive thinking, Claude decides when and how much to think:

```json
{"thinking": {"type": "adaptive"}}
```

With manual extended thinking, the developer sets `budget_tokens` to at least 1,024:

```json
{"thinking": {"type": "enabled", "budget_tokens": 1024}}
```

Thinking tokens count toward the `max_tokens` limit, so Anders must leave room for the answer itself. Which `type` values are accepted, and what happens when `thinking` is omitted, depend on the model, so he should check his model's behavior first. The beta `POST /v1/messages/count_tokens` endpoint also accepts `thinking`.